Skills in Claude is the place where an individual user adds the Clinical Trial Protocol Draft Generation skill. After downloading the `clinical-trial-protocol-skill` ZIP file and reviewing and editing the sample skill to fit their workflow, the user opens skills and selects Add, chooses the upload option, and then selects the skill zip file. If skills or Add isn't visible, the "Code execution" setting needs to be on; Team and Enterprise users contact their team admin.